**I assumed Notability only uses Claude in its student-facing features. Does the company use it internally too?**

It does use Claude internally. Beyond Notability Learn, the study layer that students see, the note-taking app company works with Claude Code and Claude Enterprise. It uses them to ship projects faster, create advanced UX flows, and build internal dashboards that measure the impact of a campaign or release. Marc Provost, Notability's Chief Product Officer, described the change: "What used to live in one person's head or a buried Slack thread now lives in one place that Claude reads and writes as naturally as we do."